**Q: I ran the command that retires the old tunnel client during a Docker Compose connect token swap (Claude Enterprise MCP tunnel), and it printed nothing at all. Did it work?**

A: Not yet. With `OLD` and `NEW` holding the old and new clients' container IDs in the same shell, the command removes the old client only if the new one has authenticated:

```bash
sleep 5; docker logs "${NEW:?}" 2>&1 | grep "at capacity" ||
  { docker logs "$NEW" 2>&1 | grep "relay authenticated" && docker stop "$OLD" && docker rm "$OLD"; }
```

After empty output, run it once more. `relay authenticated` lets you continue. Empty output a second time, or `at capacity`, means removing the second client: read the cause with `docker logs "$NEW"`, then run `docker rm -f "$NEW"`.